An application built on the Claude API has an intended purpose, and it needs Claude's behavior to be consistent and appropriate for that purpose. Generic AI responses have to become specialized interactions that fit a role, the way a math tutoring app needs replies that resemble a patient tutor's. The essential tool for that change is the system prompt, a plain string of guidance passed with the request.